# What a Commit Is in Tres Finance

In Tres Finance, a Commit is the step that brings on-chain data into the platform. It covers only wallets that have already been onboarded to the organization (the "org"), and it works by running the platform's data-collection pipeline for each of those wallets.

The `tres-data-collection-commit` skill is how a user starts a Commit from Claude Code. It belongs to the TRES Finance plugin for Claude Code, which is published in the anthropics/claude-plugins-community GitHub repository. The skill depends on the TRES Finance MCP, at https://ai.tres.finance/mcp, being connected.

## Two kinds of run

A Commit can collect at two depths. Full data collection retrieves the whole transaction history along with current balances. It takes longer, but the result is a complete ledger, so it is the mode for a first-time or complete onboarding and for historical backfill. Balances only retrieves the current asset balances and no transactions. It finishes much faster and fits cases where the user wants an up-to-date snapshot or is preparing for a quick balance validation.

## Its place in onboarding

The skill is the middle stage of the three-stage Tres Finance customer onboarding flow. The `tres-wallets-upload` skill comes first and registers the wallets in Tres. Next, `tres-data-collection-commit` runs the Commit, which is the point at which Tres actually fetches the on-chain state. Last, `tres-asset-balance-validation` cross-checks the collected balances against DeBank.